# Worked example: checking, updating and retiring a vault credential in Go

A developer maintains a Go tool built on the Anthropic Go SDK and has the ID of one credential in a vault. All of the work goes through the beta service `client.Beta.Vaults.Credentials`, whose methods are `New`, `Get`, `Update`, `List`, `Delete`, `Archive` and `MCPOAuthValidate`, each mapped to a path beneath `/v1/vaults/{vault_id}/credentials`.

First the tool fetches the credential, which is a GET on /v1/vaults/{vault_id}/credentials/{credential_id}, and then it runs the MCP OAuth validation:

```go
cred, err := client.Beta.Vaults.Credentials.Get(ctx, credentialID, getParams)

// validateParams is an anthropic.BetaVaultCredentialMCPOAuthValidateParams
validation, err := client.Beta.Vaults.Credentials.MCPOAuthValidate(ctx, credentialID, validateParams)
```

The second call posts to /v1/vaults/{vault_id}/credentials/{credential_id}/mcp_oauth_validate. It needs its own variable, since the result is an `*anthropic.BetaManagedAgentsCredentialValidation` and not a credential.

Next the developer changes the credential. `Update` uses POST on the path that `Get` reads. Both methods return `*anthropic.BetaManagedAgentsCredential`, so `cred` can be reused:

```go
cred, err = client.Beta.Vaults.Credentials.Update(ctx, credentialID, updateParams)
```

Finally the tool offers two distinct commands for retiring a credential, because the SDK has two distinct operations:

```go
// archive command
cred, err = client.Beta.Vaults.Credentials.Archive(ctx, credentialID, archiveParams)

// delete command
deleted, err := client.Beta.Vaults.Credentials.Delete(ctx, credentialID, deleteParams)
```

Archiving is a POST to /v1/vaults/{vault_id}/credentials/{credential_id}/archive and returns `*anthropic.BetaManagedAgentsCredential` again. Deleting is a DELETE on /v1/vaults/{vault_id}/credentials/{credential_id} and returns the separate type `*anthropic.BetaManagedAgentsDeletedCredential`. Each method has its own params struct, for example `anthropic.BetaVaultCredentialArchiveParams` and `anthropic.BetaVaultCredentialDeleteParams`.